A bookkeeper at a small firm notices that she asks Claude for help with the same chore every Monday morning. She would like that chore to happen on its own, without her having to open a conversation and start it again each week.

The Make plugin is meant for this case. It is listed in the Claude marketplace at claude.com/marketplace/plugins/make, and the listing says it turns recurring work a user spots in Claude into Make automations and AI Agents.

Two parts of that description match her problem. The starting point is work that repeats and that she has noticed while using Claude. The result is a Make automation or an AI Agent that keeps running in the cloud, so the Monday chore becomes something that continues to run after she has set it up.